A finance lead at a video game studio has an artist's request for a higher spending cap waiting for a decision. The budget for the quarter is fixed, so she wants to turn the request down from her own admin script. The Claude API offers the Deny Spend Limit Increase Request endpoint for this job: it denies a pending spend limit increase request. Her script sends a POST call to this path:

```
POST /v1/organizations/spend_limit_increase_requests/{spend_limit_increase_request_id}/deny
```

The path parameter `spend_limit_increase_request_id` is a string holding the ID of the request she is rejecting, and she substitutes the artist's request ID there. The call is meant for pending requests; if the request had already been approved, the endpoint would answer with HTTP 400.